**Adding a one-workspace channel rule from a bundle**

An Owner already editing a Claude Tag bundle can apply it to name-matched Slack channels without leaving the bundle's page. A rule made here is saved at once, and its reach is limited to a single workspace, picked under **Applies to** when several are connected. The steps begin with **Add place** in the **Where it applies** section and end with **Add**. In between, entering a pattern like `inc-*` under **Where** offers the choice to select for that pattern: **Create channel group**.